**Q: One of our developers gets `Invalid API key` in Claude Code, and I see a `401` in the LLM gateway log. Should I simply reissue their key?**

First find out who wrote the `401`, because two different credentials could be at fault:

- **The gateway wrote it:** fix the developer key, or the header that the key is sent in.
- **It came from `api.anthropic.com` or your provider's endpoint:** fix the provider credential, the one that the gateway holds to forward requests upstream.

Use the same check when Claude Code shows `Please run /login · API Error: 401` or `Not logged in` together with a `401` in the gateway log.